**Billing for the `drop_block_probe.py` self-test**

The self-test of `drop_block_probe.py` runs against a real model, so it appears on the bill. This Python probe verifies preserved thinking, the Claude API check on replayed `thinking` blocks, with three short requests: one that mints a block and two that replay it. Each is charged at the normal rates of the model named in `--model`. As with every run that exercises the model, state the cost and obtain the user's approval before starting.